Two situations leave a verifier of the beta Access Transparency transparency log with no proof hashes to work through. In the first, the stored checkpoint covers zero entries: any log is an extension of the empty log, so the verifier skips the request and adopts the latest checkpoint. In the second, the stored tree size matches the latest one, say 1207 and 1207: the Compliance API answers with the empty proof. The size being compared is the `from` value passed to `GET /v1/compliance/transparency_log/consistency`.